An HPC system without Docker can still run nf-core pipelines if the command is `nextflow run nf-core/<pipeline> -profile singularity`, which switches the run to Singularity. Should Singularity's cache then cause trouble, two commands point it to a folder under the home directory and make that folder:

```bash
export NXF_SINGULARITY_CACHEDIR="$HOME/.singularity/cache"
mkdir -p $NXF_SINGULARITY_CACHEDIR
```

Both remedies are given under HPC/Singularity issues in the troubleshooting reference that comes with the nextflow-development skill of Anthropic's bio-research plugin.